The Pega Blueprint connector for Claude lists exactly one tool, and its name is `Create_Blueprint`. Pega Blueprint itself is an AI-powered application design tool, and the connector makes its generation engine available to Claude via MCP (the Model Context Protocol). No other tool appears under the Tools heading of the connector's listing in the Claude marketplace on claude.com.